Three administrators at a commercial property manager can edit the login that Claude uses for the maintenance-ticket service from Slack. A script now pushes a fresh secret into it, assuming that nothing changed since setup.

The script should look first. The login is a credential in a Claude Tag Bundle, which holds credentials for outside services. Its hosts and settings, including any token endpoint, apply to the new secret, and someone else might have changed them. With the Claude Tag API (beta, Claude Enterprise organizations only), the Python SDK reads the credential by ID:

```python
client = anthropic.Anthropic()

credential = client.beta.organization.claude_tag.bundles.credentials.retrieve(
    "apc_01SvpyRQK3nN6eH9uhRA7n1q",
    bundle_id="capp_011CZkZjLP1cWxj5EtMmdgbq",
)
```

The script compares the hosts and settings with what the team expects, and rotates only if they match. Reading needs the `read:claude_tag` scope on the Enterprise Admin API key, and rotating needs `write:claude_tag`.